**Prometheus remote write shows stale `user_groups` on every Claude Code series after a group change. `resource_to_telemetry_conversion` is on. Fix?**

That setting is the cause. Terminal sessions signed in through the Claude apps gateway put `user.groups` on both the OTLP resource and each data point, and the resource keeps the old groups until Claude Code restarts. With `resource_to_telemetry_conversion` on, the OpenTelemetry Collector's Prometheus remote write exporter overwrites each data point's value with the resource's.

Delete the attribute from the resource ahead of that exporter:

```yaml
processors:
  resource/drop-user-groups:
    attributes:
      - key: user.groups
        action: delete
```

The processor acts only in pipelines that list it, so add `resource/drop-user-groups` to the metrics pipeline's `processors`. Each series then takes its `user_groups` label from its own data point.